Newfront, an insurance platform that uses Claude, cut its document processing costs by 60% through automation, according to Anthropic's customer case study. The figure applies to processing loss run documents, complex insurance documents that arrive in inconsistent PDF formats. The case study adds that the lower cost came with higher accuracy rates.